**Doubled search results after a re-import**

A museum network indexes staff Cowork transcripts for keyword search. After each full re-import, some conversations appear twice and their messages repeat. The indexer recognizes a conversation by hashing its start time together with its app name.

Start time is the weak part. In the Compliance API, available to Claude Enterprise organizations, a local session (one run on a user's machine) reports `created_at` as its earliest retained call, and that value can shift between runs as older calls expire. The stable key is `id`. Sessions from `GET /v1/compliance/apps/sessions/local` should be deduplicated on the session `id`, and re-fetched transcripts from the `/messages` endpoint on each message's `id`.

The indexer should store a value such as `clls_01HxKpLmNoPqRsTuVwXyZaBc` whole and compare it whole. Session IDs are opaque strings whose format might change without notice, so slicing or pattern-matching them is unsafe.